**Briefing: the Render plugin in the Claude plugin marketplace**

Render has a plugin listed in the Claude plugin marketplace on claude.com, at claude.com/marketplace/plugins/render. Its stated purpose covers three activities: deploying applications on Render, debugging them, and monitoring them.

According to the listing, the plugin bundles five kinds of component:

1. **Skills.** The package ships with skills.
2. **An agent.** One agent is included.
3. **Slash commands.** These are commands typed with a leading "/" character.
4. **A render.yaml validation hook.** This hook validates the render.yaml file.
5. **The Render MCP server.** MCP stands for Model Context Protocol, and the server comes preconfigured over OAuth, an authorization standard.

The listing describes the plugin twice. Its headline description reads: "Deploy, debug, and monitor applications on Render. Includes skills, an agent, slash commands, a render.yaml validation hook, and the Render MCP server preconfigured over OAuth." A shorter description lower on the same page repeats the purpose and names the skills, the agent, the slash commands and the hook, but leaves out the MCP server.

Alongside the descriptions, the marketplace page offers an install option and a link for viewing the plugin's code. The install count shown on the page was 331 when it was captured.